From the Claude Platform on AWS service page in the AWS Console, a tech lead at a karaoke-playlist startup tries to open the web interface and is refused. His policy has the right-looking permission, attached to the ARN of the one workspace he works in.

Signing in to the Claude Console through the AWS Console federation flow is authorized by `AssumeConsole`. That action maps to no API route and binds to no workspace ARN, so the workspace-scoped statement grants nothing. It needs the wildcard resource:

```json
{
  "Effect": "Allow",
  "Action": "aws-external-anthropic:AssumeConsole",
  "Resource": "*"
}
```

A single-workspace version of this access is not available, because a Claude Console session covers the whole organization. Some Claude Console pages also bypass IAM action checks. Whoever edits the policy should confirm that the tech lead may see and act on the entire organization before adding the statement.